`HTTP 403 Forbidden`, `HTTP 503 Service Unavailable` and `authentication service unavailable` share one trait in the tunnel client's log of a Claude Enterprise MCP tunnel: a new token fixes none of them. Their remedies differ, though.

| Message | What to do |
| --- | --- |
| `HTTP 403 Forbidden` | Check each restriction that your organization uses. |
| `HTTP 503 Service Unavailable` | Wait for the tunnel client to retry. |
| `authentication service unavailable` | Wait for the tunnel client to retry. |